**Retiring the laptop under the desk**

A community radio station lets an agent tidy its playlists by running scripts on an old laptop, and the volunteer who looks after it wants the machine gone. In Claude Managed Agents (beta, header `managed-agents-2026-04-01`), an environment defines the sandbox where an agent runs, and setting `"type": "cloud"` inside its `config` selects a cloud sandbox.

Two fields customize it. `packages` installs software before the agent uses the sandbox, and `networking` controls outbound access. In Python:

```python
environment = client.beta.environments.create(
    name="playlist-cleanup",
    config={
        "type": "cloud",
        "packages": {"pip": ["pandas"]},
        "networking": {"type": "limited", "allow_package_managers": True},
    },
)
```

Had the station preferred to keep the work on its own hardware, the matching option would be self-hosted sandboxes, which run on the developer's own infrastructure.